**JSON-RPC error `-32602` in the MCP Tasks Extension**

`-32602` (Invalid params) is the error that SEP-2663, the MCP Tasks Extension proposal created 2026-04-27, assigns to an invalid or nonexistent `taskId`, the identifier of an asynchronous task. The strength of the rule depends on the method: a server MUST return it for `tasks/get`, and SHOULD return it for `tasks/update` and `tasks/cancel`. As a Final SEP, it records the design as accepted, and the current specification is the authority on requirements.

```json
{
  "jsonrpc": "2.0",
  "id": 70,
  "error": {
    "code": -32602,
    "message": "Failed to retrieve task: Task not found"
  }
}
```